Mei opened a pull request that fixes a typo in the help pages and also adjusts a pricing function. The help pages have a lenient rule that lets Claude approve with one person, so she wonders why the pull request still waits for a second reviewer.

Claude Approvals produces one verdict per pull request, and it is the strictest of those that apply across all changed files. In a rule's `verdict`, the `claude` value `blocks` outranks `comments`, and `comments` outranks `approves`. Every rule's `seats` requirement, which says how many people have to approve, has to be met as well. The pricing rule sets `claude: comments` and `seats: 2`, so Claude comments and two people are needed.

One person can count in several rules, so Mei doesn't need three separate reviewers. Where rules set different `max_age` values, results expire at the shortest one.